Tamar, a backend developer, has been asked to add Claude to her company's application through Amazon Bedrock. She has been piecing things together from scattered blog posts and wants one ordered path instead.

Claude Academy, at academy.claude.com, has a course for this called "Claude with Amazon Bedrock". It opens with a course introduction and an overview of Claude models, then moves through eight modules in this order:

1. Working with the API
2. Prompt evaluations
3. Prompt engineering
4. Tool use
5. Retrieval Augmented Generation
6. Features of Claude
7. Model Context Protocol (MCP)
8. Agents

Because the course starts with API basics and finishes with agents, Tamar can follow it from beginning to end. She finds it under Courses in Claude Academy.